**Printing a federation rule's JSON from the terminal**

To see the JSON for one workload identity federation rule in the Claude API, put its `fdrl_...` ID in `FEDERATION_RULE_ID` and an `org:admin` OAuth access token in `ANTHROPIC_API_KEY`. An Admin API key in that second variable will not be accepted. Then run:

```bash
curl https://api.anthropic.com/v1/organizations/federation_rules/$FEDERATION_RULE_ID \
    -H 'anthropic-version: 2026-10-21' \
    -H "Authorization: Bearer $ANTHROPIC_API_KEY"
```

The token is sent as a bearer value in `Authorization`, and the version header is optional. This command calls the endpoint named Get Federation Rule.